**Worked example: the values behind one Android session**

Consider a developer building an Android app on the Zoom Video SDK and following the environment variables reference in the video-sdk skill of the Zoom plugin. That plugin is partner-built, works with Claude, and lives in Anthropic's knowledge-work-plugins repository. Four of the values in the reference originate in the developer's own app and backend.

*Before any session.* The developer sets `VIDEO_SDK_TOKEN_ENDPOINT`, which the reference lists as required. It holds the URL that the Android app uses to fetch its token, and the developer reads it from the backend's deployment config.

*Naming the session.* A user opens the app to join a call. The app's own workflow generates `VIDEO_SDK_SESSION_NAME`, the id of the session or topic. The reference marks this variable "Runtime".

*Naming the participant.* The app also needs the name to display for this person in the session. That is `VIDEO_SDK_USER_NAME`, the other variable marked "Runtime", and it is generated from the app's user profile.

*Getting the token.* The app requests a token from the URL in `VIDEO_SDK_TOKEN_ENDPOINT`. The token itself, `VIDEO_SDK_TOKEN`, is a runtime-only value, and the reference states that it should be short-lived and generated server-side. The developer therefore has the backend create it with a short lifetime, and the Android app does not generate it.

Each of the four values has a separate origin. The endpoint URL comes from deployment config, the session name from the app's workflow, the display name from the user profile, and the token from the server.